To authenticate a Python client for Claude Platform on AWS with a time-limited token rather than a long-lived AWS Console key, use the same `api_key` argument that a Console key would go into. The beta `AnthropicAWS` client takes both kinds of key this way. The token, a short-term API key built from your AWS credentials, comes from calling `get_token()` on a `TokenGenerator`:

```python
from anthropic import AnthropicAWS
from token_generator_for_aws_external_anthropic import TokenGenerator

generator = TokenGenerator(region="us-west-2")
client = AnthropicAWS(api_key=generator.get_token(), aws_region="us-west-2")
```